**Q: Can the Clinical Trials connector find studies near a location? And how many results come back?**

It can. The tool is `trials_search`, listed in the Healthcare MCP Tool Reference for the Prior Authorization Review Skill in Anthropic's anthropics/healthcare repository. It belongs to the Clinical Trials MCP connector and searches ClinicalTrials.gov by condition, intervention, sponsor, location, status or phase. For questions about distance, it supports geographic radius search. A search returns up to 100 results, sorted by most recently updated, so the trials at the top of the list are the ones whose records changed most recently. When one result needs a closer look, the connector's other tool, `trials_details`, retrieves it by NCT ID.